`oidc.issuer` is the `gateway.yaml` key that names the OpenID Connect (OIDC) issuer of the identity provider the Claude apps gateway uses. If boot exits with an OIDC discovery error after `config.load`, that issuer is unreachable or its TLS chain isn't trusted. Confirm that the gateway's pod can reach the issuer and that the issuer serves `/.well-known/openid-configuration`. When the identity provider uses private PKI, set `ca_cert_pem`, which lives under `oidc` as `oidc.ca_cert_pem`.